**How a workflow ends up in tag mode or agent mode**

Supplying a `prompt` input to a workflow step makes Claude carry out that task, which is called agent mode. A comment or issue event that mentions `@claude` leads to tag mode instead, where Claude answers the mention on the issue or PR. The choice between the two is made automatically by the function `detectMode()`, which lives in `src/modes/detector.ts` and returns the mode name, "tag" or "agent". The GitHub Action that works this way is Claude Code Action, whose code is in anthropics/claude-code-action.